**How a Managed Agents session reaches your infrastructure**

For Claude's tool calls to execute on your own machines, some process there has to pick up work. A new Claude Managed Agents session is placed in a queue as a work item. Your process claims it, fetches the skills belonging to the agent and the memory stores belonging to the session, runs every requested tool call on the local host, and sends each result back. That process is the environment worker, and the queue it serves is an environment of type `self_hosted`, part of the beta self-hosted sandboxes feature.